**How a workflow run starts in Claude Managed Agents**

A workflow run is the background execution of a program that an agent writes to run many agents, part of dynamic workflows in Claude Managed Agents (beta). It starts without any additional API call. You describe the work in a `user.message`, and the agent determines whether to begin a run and when. Instructions in that message or in the agent's system prompt influence the decision. Permission policies cover the tools that a run's agents call, and they don't apply to starting the run. Dynamic workflows need the `multiagent_20261001` type, which isn't available on Amazon Bedrock.